**Hi, first time building an image for self-hosted Claude Managed Agents with memory stores. My containers are thrown away after every session. Won't the agent's memories vanish with them?**

They won't, provided the container exits cleanly. A memory store lives on Anthropic's side; the SDK's `EnvironmentWorker` copies it into the sandbox and uploads the agent's changes before the sandbox exits. So the image needs a writable `/mnt/memory`, but you don't have to bind-mount the memory directories to the host. Discarding the sandbox leaves nothing to clean up either.

The case to watch is stopping a container early. Send a signal, such as SIGTERM, that your entrypoint turns into cancellation of the worker, so that the upload still runs. A kill skips teardown, and edits that hadn't synced yet are lost.